Paytm Payment Gateway, according to its Claude marketplace listing, supports five kinds of payment work through conversation with Claude: looking up transactions, searching payment links, tracking refunds, reviewing settlement status and reconciling payments. The listing sums up the approach with the line "No dashboard switching, no API calls," meaning the user does these tasks by talking to Claude about the connected Paytm merchant account.